Dmitri looks after the computers at a small architecture office. One of the designers has asked to add a storage-clearing tool to Claude, and Dmitri keeps an inventory of such add-ons, with a line for every part that comes bundled inside. He needs the exact names before he updates his list.

The tool is Mac Disk Cleaner, a plugin in the Claude marketplace. Its listing has a "What's included" heading with two components under it:

- disk-explorer
- mac-cleanup

Dmitri records both names as written, in lowercase with a hyphen. For the purpose column, he uses the listing's description of the plugin as a whole: it frees up disk space on a Mac by clearing caches, finding large files, and giving smart storage recommendations. The two component names appear at claude.com/marketplace/plugins/mac-disk-cleaner, the same page that carries the Add to Claude link.